**`max_wait_seconds` on the wait tool**

`max_wait_seconds` is an optional number on the wait tool (`wait_20261101`) of the Claude beta Messages API, the tool the model calls while a tool call is still running. It states the longest that a single wait may last, and it accepts values from 1 through 86400 seconds. The model is informed of the limit. The API does not enforce it, however, so the calling code is responsible for ending the wait.

```json
{"type": "wait_20261101", "name": "wait", "max_wait_seconds": 300}
```